The `AskUserQuestion` tool, which lets an agent put structured questions with concrete options to a user, automatically appends a free-text option to every question. An agent therefore has no need to write an "Other" choice by hand. The Claude API skill's `latency-optimize` workflow relies on this: it tells the agent to supply two to four concrete options per decision and to leave out an "Other" entry of its own.